`/my-voice`, the custom skill that holds a person's writing profile in Claude Cowork, is personal by design. The pattern can still spread in two ways. Teammates can build their own version by following the same steps, or the owner can share theirs with an EA (executive assistant) or comms partner who drafts on their behalf.